Having added logins with other providers before, the builder of a piano practice tracker reaches for `access_token` after exchanging a Claude login code, expecting it to identify the student. Sign in with Claude, a Beta Service, doesn't need that field for sign-in. The token endpoint, `https://auth.claude.com/v1/oauth/token`, answers with JSON like this example:

```json
{
  "access_token": "EXAMPLE_ACCESS_TOKEN",
  "token_type": "Bearer",
  "expires_in": 3600,
  "id_token": "EXAMPLE_ID_TOKEN",
  "scope": "openid email"
}
```

The field to read is `id_token`. It's a JWT signed by Anthropic that holds claims, meaning facts about the user. In Python with `httpx`, `response.json()["id_token"]` extracts it.

Extracting the token isn't the end of the work. The back end must validate the ID token before it uses any claim: it verifies the signature, then checks `iss`, `aud`, `exp` and `nonce`.